After finishing the opening exercise of an agent-building course, a site reliability engineer named Dana remembers there was a scenario about investigating incidents. She cannot recall what it was called or how to launch it.

In the Agent SDK Workshop (anthropics/agent-sdk-workshop), a hands-on course for the Claude Agent SDK for Python, these scenarios are called breakouts: use-case exercises in which a participant assembles an agent from pre-built tools and sub-agents. One subcommand both finds and runs them. With no name, `./workshop breakout` lists the available breakouts. With a name, `./workshop breakout <name>` runs that specific one.

```bash
./workshop breakout
./workshop breakout sre-agent
```

Dana runs the first line, spots `sre-agent`, the incident investigation breakout, and starts it with the second line. A Windows user would prefix the command with `python`, as in `python workshop breakout`.